When its database is unreachable, the Model Context Protocol (MCP) server at Nadia's bicycle rental company tells the client so in a format that someone improvised. She wants the message to match what clients expect.

MCP Logging defines the shape. A server sends a JSON-RPC notification with the method `notifications/message`, and its params hold `level` (the severity), an optional `logger` name, and `data` (arbitrary JSON-serializable content):

```json
{
  "jsonrpc": "2.0",
  "method": "notifications/message",
  "params": {
    "level": "error",
    "logger": "database",
    "data": {
      "error": "Connection failed",
      "details": {
        "host": "localhost",
        "port": 5432
      }
    }
  }
}
```

The server must declare the `logging` capability, and it may send this only for a request whose `_meta` includes `io.modelcontextprotocol/logLevel`. Logging is deprecated as of protocol version `2026-07-28`, so Nadia's existing server SHOULD migrate to `stderr` for stdio transports or to OpenTelemetry.